**Day AI and its Connector for Claude**

Day AI is a CRM, or customer relationship management system, listed in the Claude marketplace on claude.com. The listing opens with the tagline "Know everything about your prospects & customers with CRMx" and describes the product as an "AI-Native CRM."

By the listing's account, the raw material is everyday communication. Day AI takes emails, chats and meetings and transforms them into richly-structured CRM data. That data is stored in what the listing calls an LLM-optimized format, meaning one designed for large language models, and the stated purpose of the format is deep, relevant context retrieval.

The link between this data and Claude is the Day AI Connector. Once it is added, Claude has direct access to the user's richly-structured customer data in Day AI. The listing says this access enables intelligent automation and decision-making grounded in real customer context.

Retrieval appears in the Connector's tool list as well. A tool is a named operation that the Connector makes available to Claude, and four of them concern search and lookup: `keyword_search`, `search_related_objects`, `read_object_history` and `web_search`. The listing gives these tools by name only. Their names point to searching by keyword, finding related objects, reading an object's history and searching the web.